Noor, a front-end developer, switched her conversation in the Claude Desktop app's Code tab to a serif font with rounded bubbles. The box where she types and the snippets of code in replies look unchanged, and she suspects a bug.

Nothing is broken. Her Claude Code mod, a plugin that passes a message `style` object to `$.theme.set`, reaches only the parts named by five keys: `Text`, `Heading`, `UserMessage`, `AssistantMessage`, and `ToolUse`. Other parts keep the app's look, including permission prompts, the questions Claude asks in a dialog, code blocks, and the prompt box.

Noor can stop adjusting `style` to reach those parts, since none of the five keys covers them. The message style itself requires Claude Code v2.1.329 or later in the Code tab, and it doesn't appear in the terminal, the VS Code extension, or the mobile app.